**We keep people data in Gusto and track deadlines in Asana. Which of our systems should I hook up to Claude Cowork for the review cycle, and what does each one give it?**

Add a connector for each tool you want Claude to use. You control the permissions and access. Three connectors are suggested for administering a performance review cycle in Claude Cowork:

- **Gusto** pulls the roster, reporting lines and review-cycle dates, so the review packet is built for the right people.
- **Asana** is optional. It reads the review-cycle tasks and deadlines so that nothing slips between self-review and calibration.
- **Google Drive** is also suggested.

Since you track deadlines in Asana, that optional connector fits your setup, though the workflow doesn't depend on it.